**Explaining why an answer was marked wrong**

A pharmacy-inventory question bot on the Claude API failed a case, and the stock manager wants to know what a right answer would have been. On a custom results page for an eval hillclimb (HTML built in addition to `report.html` while the app is improved round by round), a grade doesn't stand alone: what the case expects and the grader's reasoning go beside it. Two exceptions apply. If the app under test can read the flow directory, where the page lives, expected answers are left off the page. And for cases in the test split, the held-out set, the judge's explanation is only linked and never embedded, because the session that proposes changes must not see held-out content.